Kwame, a platform engineer, wants to know who runs Claude in fast mode with very long contexts. Today he pulls everything and discards most of it.

The Claude API's `GET /v1/organizations/analytics/user_usage_report` filters on the request:

```http
GET /v1/organizations/analytics/user_usage_report?starting_at=2026-05-01T00:00:00Z&speeds[]=fast&context_windows[]=200k-1M
```

`speeds[]` takes the inference modes `fast` or `standard`, and `context_windows[]` takes the pricing tiers `0-200k` or `200k-1M`. He can also narrow by `user_ids[]` (tagged user IDs), `models[]` (all models by default), `products[]` (all products by default) and `slack_channel_ids[]`. For inference regions, `inference_geos[]` accepts `global`, `us`, or `not_available`, which matches rows where the region is unset. Each array filter holds at most 100 items.

This legacy endpoint needs a Claude Enterprise plan and an API key with the `read:analytics` scope. New integrations should use `GET /v1/organizations/analytics/usage`.